**Q: We haven't picked a cloud yet. Which Claude models would let us add system instructions mid-chat wherever we land: bedrock-runtime, Claude Platform on AWS, Google-managed Google Cloud, or either kind of Foundry?**

Six models cover all of those for mid-conversation system messages (`role: "system"` entries appended to `messages`) through the Messages API:

- Claude Opus 5.5
- Claude Opus 5
- Claude Opus 4.8
- Claude Sonnet 5.6
- Claude Sonnet 5.5
- Claude Haiku 5.5

Each is supported on Amazon Bedrock (bedrock-runtime), Claude Platform on AWS, Claude Models on Google Cloud (Google managed), Microsoft Foundry (hosted on Anthropic) and Microsoft Foundry (hosted on Azure). On bedrock-runtime you must call InvokeModel, not Converse. Amazon Bedrock is listed separately from bedrock-runtime, and that separate list omits Claude Sonnet 5.6.